After installing Anthropic's Small Business plugin, a bakery owner opens one of its files and finds a detailed description of how someone called Ray Okonkwo of Okonkwo Mechanical writes. She asks whether her emails will come out sounding like him.

The file is `voice-profile.md`, where the plugin stores the owner's writing voice for the skills that draft in their name. Ray's profile appears under the heading "Worked example": it describes a sample owner and shows how specific a finished profile should be.

The file ships with no owner profile built. Its last part, headed "Profiles", contains only this note: "No profile built yet. The first one gets written here." The baker's own profile goes in that spot once it has been built from her real writing, ideally 15 to 30 emails she sent to customers and prospects.